**`/model <name>` and the `Model '...' not found` message**

In Claude Code, `/model <name>` switches to a model by name. A name that can't be a model ID at all, one containing spaces for example, gets the `Model '...' not found` message, the same wording used when a model's existence can't be confirmed. On providers that have provider-specific model IDs, the message may add a `Try '...' instead` suggestion, which names your provider's ID for a fallback model.